A 403 `permission_error` from the Claude Messages API that reads `Your IP address isn't in this organization's allowed range.` points to the network that the call came from. The request's public address falls outside the IP ranges that the organization has approved. This is IP allowlisting, a beta feature, at work: once it is on, calls to covered endpoints from unlisted addresses are turned away.